In the root-cause-capa skill from Anthropic's Claude for Manufacturing plugin, candidate causes are ordered by evidential strength, and each one comes with two tests: one that would confirm it and one that would kill it. In the skill's example of a too-hard material lot, the confirming test is to hardness-test three retained parts from each lot, and the killing result is LOT-77188 parts showing the same drift on re-measure. These tests let the quality engineer choose the cheapest discriminating one instead of working down the list.